An owner of a Claude artifact may get a notice that somebody else invited a person or changed an invited person's access. This can happen on Team and Enterprise plans because the right to invite isn't limited to the owner there. Every person with edit access holds it, even an editor brought in from outside the organization. The owner keeps that right as well. The feature involved is inviting people by email, which is in beta.